**Why sends still prompt after allowing every tool**

An administrator who allows all tools of the local Microsoft 365 connector at once will find that Claude keeps requesting approval before sending mail, creating or updating events, or posting to Teams. From Claude Desktop 18.57950.1, those eight send tools treat a pattern-based `allow`, whether `"*"` or something like `outlook_*`, as `ask`. Only an `allow` under the exact tool name, from an accepted configuration source such as device management, can take effect for them.

```json
{
  "toolPolicy": {
    "*": "allow"
  }
}
```